**Came across `option.WithJSONSet("some.json.path", ...)` in a Go codebase that calls Claude. What does it do, and what is that dotted string?**

`option.WithJSONSet(path, value)` is a request option in the Anthropic Go SDK that adds an undocumented field to the JSON request body. The SDK's params structs are typed for the documented Claude API, and this option lets you send something they don't cover.

The dotted string is the path, written in sjson syntax, and it says where in the body the value belongs. The second argument is the value to place there, which in this example is a map:

```go
option.WithJSONSet("some.json.path", map[string]string{"my": "object"})
```

You pass it after the params argument on a call such as `client.Messages.New()`, in the same position as any other request option.